**A subagent was updated, but the coordinator still uses the old prompt**

After a child agent gets a new version in Claude Managed Agents (beta header `managed-agents-2026-04-01`), a coordinator created earlier goes on sending work to the previous version. The cause is that child versions were fixed at the moment the coordinator was created. To pick up the newest versions, call `agents.update` on the coordinator as well; changing any of its fields is enough to trigger re-resolution. The pinned list being refreshed is the coordinator's `multiagent` roster, which names the agents it can delegate to.